**How to start using the Windsor.ai plugin with Claude**

1. **Add the plugin.** Windsor.ai's Claude marketplace page, claude.com/marketplace/plugins/windsor-ai-connector, has an "Add to Claude" link. The listing says the plugin lets you ask Claude about data from 350+ sources in one chat and afterwards change campaigns, posts and listings.

2. **Count the sources you need.** A data source is a platform such as Google Ads or Shopify. Windsor.ai's free-forever plan covers 1 data source and requires no credit card. Anything beyond that takes a paid plan, and paid plans begin at $19/month, billed annually, for 3 sources.

3. **Connect each source.** Ask Claude for the sign-in link. That request is the method the listing gives for adding a source.

4. **Ask questions, then request changes.** The listing states that Claude asks for your confirmation before each change runs. It also states that new campaigns, ad sets and ads are created paused.

The listing also names the plugin's tools, without describing what each one does. Three carry "connector" in their names: `get_connectors`, `get_connector_authorization_url` and `get_connector_connect_info`. Others refer to data, fields and options: `get_data`, `get_fields`, `get_options`, `get_custom_fields` and `create_custom_field`. Two refer to actions, `list_actions` and `execute_action`, and one refers to files, `upload_files`.